`client.Messages.Batches` is the standard batch service in the Claude Go SDK. It creates, polls, cancels, lists and reads Message Batches, which are collections of Messages API requests processed asynchronously. The SDK has a second service beside it, `client.Beta.Messages.Batches`, and any batch that needs a beta feature goes there instead.

```go
// Standard batch
client.Messages.Batches

// Batch that needs a beta feature
client.Beta.Messages.Batches
```